Amira, a marketing intern at a pet-food brand, planned a 45-second spot, but her assembled video runs short. She had copied the voice, synthesized the later lines, and matched lips to them afterwards.

The QuickDesign skill's voice-continuity reference describes this as a typical wrong pipeline. Segment 1 is generated natively with Seedance 2.0 R2V (reference-to-video), which is correct. Then the run extracts audio, clones the voice, uses text-to-speech (TTS) for segments 2 and 3, generates two silent R2V clips, lipsyncs both, and concatenates. According to the reference, lengths drift, to 35s instead of a 45s target, because lipsync's `sync_mode=cut_off` truncates each silent video to the length of its TTS audio. The recommended alternative is to pass segment 1's extracted audio to later segments with `--reference-audio`, so each segment generates its own speech.